**Q: What is the diagnostics file in Anthropic's ad-manager skill for?**

A: It is a reference on how to read an ad account "without fooling yourself." The file is `small-business/skills/ad-manager/reference/diagnostics.md` in the GitHub repository anthropics/knowledge-work-plugins, and it belongs to the ad-manager skill of Anthropic's Small Business plugin. It covers three things: cutoffs for campaign status, the minimum volume of data needed before drawing a conclusion, and what each signal actually means. Its starting premise is that small accounts produce noisy numbers. In its words, "Most bad ad advice is a two-week swing read as a trend," which is why it sets data minimums before any decision is made.